A podcast transcription service that writes episode summaries with Claude runs the same Python container in staging and in production. Staging traffic has to reach a different server address, and the team currently maintains two branches that differ in one line.

One codebase is enough, because the Anthropic Python SDK accepts the base URL, the address that its requests are sent to, in two ways. The first is the `base_url` argument of `Anthropic(...)`:

```python
from anthropic import Anthropic

client = Anthropic(base_url="http://my.test.server.example.com:8083")
```

The second is the `ANTHROPIC_BASE_URL` environment variable. The podcast team sets that variable in the staging container and creates the client with no address in the code:

```python
client = Anthropic()
```

The argument suits a script that always talks to one known server. The environment variable suits this deployment, where the address belongs to the environment and the Python code stays identical.